**Q: New here. My manager said "just use Claude Platform on AWS." Is that another name for Bedrock?**

No, they are different products. Anthropic operates Claude Platform on AWS, and it has same-day parity with the first-party Claude API. In practice, that gets you many features that Amazon Bedrock doesn't support.

Generally available (GA) on Claude Platform on AWS and missing on Bedrock: web search, web fetch, code execution, Agent Skills, programmatic tool calling, Message Batches, the Files API, the Models API and the `inference_geo` data residency setting.

In beta there, as on the Claude API, and also missing on Bedrock: the MCP connector, the advisor tool, message threads, self-hosted sandboxes and OpenTelemetry API spans. Confirm which product your team's project targets before copying any sample code.